When the Helm chart's setup component has created an MCP tunnel through programmatic access (research preview on Claude Platform), the operator still needs its domain to test the deployment. One route is the Claude Console: pick the tunnel's workspace in the sidebar, go to `platform.claude.com/workspaces/default/resources/mcp-tunnels`, and open the tunnel's detail page. The other stays in the terminal and decodes the `tunnel-domain` key of the `mcp-tunnel` Secret:

```bash
kubectl -n mcp-tunnel get secret mcp-tunnel \
  -o jsonpath='{.data.tunnel-domain}' | base64 -d
```